A developer who opens a 600-case eval for a Claude API application and starts at case one has picked the wrong method. The scaffolding code (the harness) and the scoring code (the grader) can be read through end to end, but a case set of that size should not be read inline. The work is better divided by depth: an exhaustive script over everything, a careful read of a sampled subset, and a single model call for each case. These are tiers 1, 2 and 3 of the case-set audit.